You added an MCP server as a connector on claude.ai, yet Claude Code's `/mcp` list doesn't include it. A different credential may be taking the place of your claude.ai subscription login, such as an environment variable like `ANTHROPIC_API_KEY`, an `apiKeyHelper` setting, or an active profile. Remove whichever one applies by unsetting the variable, removing the setting, or switching off the profile, then run `/login` and select the claude.ai account. The command that tells you which method is active is:

```text
/status
```